# Streaming Output in Claude Code Print Mode

Claude Code's print mode, started with `-p` (`--print`), runs a query and then exits. A program that wants to watch the run selects `--output-format stream-json`, and several flags then control what the output stream contains.

**Partial streaming events.** `--include-partial-messages` adds partial streaming events to the output. It needs both `--print` and `--output-format stream-json`.

**Subagent transcripts.** By default, Claude Code leaves out the text and thinking blocks of a subagent that runs in the foreground. `--forward-subagent-text` emits those blocks as `assistant` and `user` messages that carry `parent_tool_use_id`, which lets a consumer rebuild each subagent's transcript. The flag requires Claude Code v2.1.211 or later, `--print`, and `--output-format stream-json`. The environment variable `CLAUDE_CODE_FORWARD_SUBAGENT_TEXT` turns on the same behavior.

**Hook lifecycle events.** `--include-hook-events` puts hook lifecycle events into the stream and requires `--output-format stream-json`. Events for `SessionStart` and `Setup` hooks are always present, so they do not depend on this flag.

**The input side.** A separate flag, `--input-format`, declares the format of what print mode reads. Its two options are `text` and `stream-json`.

```bash
claude -p --output-format stream-json --verbose --include-partial-messages "query"
claude -p --output-format stream-json --verbose --forward-subagent-text "query"
claude -p --output-format stream-json --verbose --include-hook-events "query"
claude -p --input-format stream-json --output-format stream-json --verbose
```

The first three commands each add one kind of content to the output. The last uses `stream-json` for both input and output.